# Pre-launch checklist for a hand-written Claude API tool loop

Use this list when your own code, rather than an SDK tool runner, executes client tools and returns `tool_result` blocks to Claude.

- [ ] **Failures are flagged.** Whenever a client tool breaks, or the call Claude made is invalid, the loop answers with a `tool_result` block in which `is_error` is `true`.
- [ ] **Retries are bounded.** After an error result, Claude might request the same tool again in a new `tool_use` block. The loop counts these attempts and stops at a limit that you choose.
- [ ] **Error text is useful to Claude.** Search the codebase for generic strings such as `"failed"`. Each replacement names the problem and the next step, so that Claude has enough context to recover or change course without guessing:

```json
{
  "type": "tool_result",
  "tool_use_id": "toolu_01A09q90qw90lq917835lq9",
  "content": "Rate limit exceeded. Retry after 60 seconds.",
  "is_error": true
}
```

- [ ] **Inputs match the schema.** Where tool inputs must conform to the tool's schema, the tool definition turns on strict tool use with `strict: true`.
- [ ] **Pending server calls are respected.** Server tools are the ones Claude runs internally. When a response pairs a client `tool_use` block with a `server_tool_use` block that has no result yet, the follow-up `user` message carries only the client tools' `tool_result` blocks, with no text added.
- [ ] **The tool list stays stable.** That follow-up request repeats the same `tools` array. For a server tool that Claude called directly, the API runs it on this request, and the loop expects the next response to begin with its result block.